# Review comments on a draft staff guide for Claude under the unified HIPAA configuration

The draft describes which features of a Claude Enterprise organization may handle protected health information (PHI) after the unified HIPAA configuration is applied. Several lines overstate what the Business Associate Agreement (BAA) covers.

**Draft: "Anything turned on is safe for PHI."**
Replace this. PHI goes only into features marked covered, and the Implementation Guide for HIPAA Entities on the Anthropic Trust Center is the authority. Add that the BAA version matters: chat and Cowork (local mode) need one accepted after December 2, 2025.

**Draft: "Chat and everything in it is covered."**
With HIPAA enabled, chat, voice, web search, Research, and classic projects used in chat are covered. New artifacts are not, and only legacy artifacts created in a chat are. File creation and code execution need an Owner to have them on, and their coverage stops at network access and external websites.

**Draft: "Approved connectors are covered."**
An Owner must accept the terms of each connector managed in organization settings before members can use it. That step grants access, not BAA coverage.

**Draft: "Skills are covered."**
With Skills on, the BAA covers storage of skill files only, not the actions that skills drive. Tell members never to put PHI in skill names.

**Draft: "Inference hooks and the Compliance API are fully covered."**
Hooks are covered once an Owner sets them up, but the endpoint receiving requests is not. The Compliance API is covered for chat, local session, and cloud session records.

**Draft: "Use Claude Code however you like."**
Terminal use is covered only with a Claude Enterprise sign-in and a direct connection to Anthropic. Exclude cloud providers, LLM gateways, custom base URLs, the VS Code and JetBrains extensions, and Claude Console API keys, unless that Console organization has zero data retention (ZDR).